A Compliance Access Key, the scoped Claude Enterprise credential for the Compliance API, should carry the smallest set of scopes its integration needs. For an audit pipeline that reads only the Activity Feed, `read:compliance_activities` alone is enough. For an eDiscovery tool that reads chats and files but never deletes them, `delete:compliance_user_data` is unnecessary and can be left off.